Code Modernization, a plugin for Claude Code, has one telemetry hook that runs at the start of a session, once per plugin version on each machine. It sends the numbers describing what the plugin runs on: operating system, python and the folder's path characteristics. The point is that a machine where nobody gets as far as typing a command is still counted once. This is the one number sent without the user using the plugin.